Enforce mode of the pull request review crew (`pr-review-crew`, anthropics/claude-quickstarts) is switched on in `crew.toml` on the default branch, where you also list `reviewers` as GitHub logins:

```toml
mode = "enforce"
```

Among the other repository settings it needs, `.github/` and `tools/pr-crew/` go into `CODEOWNERS`, with "Require review from Code Owners" turned on. After that, any change to the workflow or to the crew itself requires approval from its owners.